**`fallback_has_prefill_claim` is true. What exactly do I send?**

Beta Messages API refusal, I have a token and this flag is `true`. Steps, please.

**Answer:** That flag in `stop_details` is set only when `fallback_credit_token` (the code that refunds the cache-miss cost of retrying on the fallback model) is present. A value of `true` means you may redeem the token by continuing the partial response:

1. Start from the same request body.
2. Append one `assistant` message whose content is the refused response's `content`.
3. Strip any trailing whitespace from the final text block.
4. Omit unpaired `tool_use` blocks.
5. Attach the token as `fallback_credit_token`.

If this retry is rejected with a 400 even though the flag was `true`, fall back to resending the original request body with the token.